**A colleague warned me that merging wipes the imported project's instructions when my own project already has some. Still true?**

Only on older versions. Before Claude Desktop 20.10192.0, merging a duplicate imported project into an existing project that has instructions of its own deletes the imported instructions. In Claude Desktop 20.10192.0 or later, running in third-party (3P) mode, the imported instructions are shown in your existing project for you to review and accept, even when that project already has its own. Claude keeps following your project's instructions meanwhile, and follows the imported ones only after you accept them. Check your version before clicking **Merge into existing** if both projects have instructions.